Inference hooks can serve as a recording tool with no policing at all. The feature, limited to Claude Enterprise organizations, has Anthropic send a signed `POST` containing the conversation transcript to the organization's server for each governed request. A capture-only server applies no conditions to what it receives. It always gives the same answer:

```json
{"action": "allow"}
```

After responding, it persists the frame, meaning the request body that Anthropic delivered.